Judging fit or positioning a product requires knowing what the user's own company sells and to whom (its ICP), whereas a plain lookup does not, so that knowledge is loaded only for steps that use it. Claude is told to gather it in a fixed order: the name, domains and summary in `Me.company`, then an Organization lookup if that is empty, then a web search, and finally a question to the user, limited to once per session. The compose-outreach skill in the partner-built Common Room plugin calls this information "company context".